**Blocking a version, a generation, or a family**

An operations manager at a travel company wants to hide one Opus release from staff while the older Opus models remain available. He isn't sure how much of the model's ID to type.

In Claude Desktop on third-party (3P), version 20.10192.0 or later, the `deniedModels` list turns models off, and the form of each entry sets its reach:

* `opus`, `sonnet`, `haiku`, or `fable` turns off every model of that family, including later ones.
* An ID with a full version, such as `claude-opus-5-5`, turns off that version, with any date or provider prefix in its ID.
* An ID with only the main version, such as `claude-opus-5`, turns off every 5.x version of that family.

For a single release, he uses the full version:

```json
{
  "deniedModels": ["claude-opus-5-5"]
}
```